**The Egress section in Claude Desktop's configuration window**

The **Egress** section of Claude Desktop's in-app configuration window exports an allowlist of the network hosts that the app needs on third-party inference. Those hosts depend on the configuration that the administrator built. Export the list before rolling out to devices, and open each host on the organization's perimeter firewall. The export can leave some hosts out, so the hosts needed by any features you turn on have to be opened as well.